Henrik runs a restaurant kitchen and pastes the current menu file into an AI application each time he asks for help planning prep lists. Nothing has to be changed or triggered; the application only needs the information as background.

Resources in the Model Context Protocol (MCP) fit this job. A resource is a data source, exposed by an MCP server, that gives an AI application contextual information. File contents, database records and API responses are all examples.

Henrik's nephew, who codes, sets up an MCP server that exposes the menu file as a resource. The MCP client, which is the component that keeps the application's connection to that server, discovers what is available through the `*/list` method for resources and retrieves the menu with `resources/read`. Had Henrik wanted the application to perform an action, such as placing a supplier order, a tool run with `tools/call` would be the matching primitive.